# Who reviews Claude's actions in Auto mode on Amazon Bedrock

Claude Desktop on 3P can be configured to use Claude models on Amazon Bedrock. In such a deployment, **Auto mode** relies on a safety check that looks at Claude's actions and blocks those it judges risky. Two different parties can perform that check.

The first is the model provider. A session asks the provider for the review, and every request that asks for it carries a description of the session, including details such as folder paths and a user name.

The second is Claude Code, the software that runs Claude Desktop's sessions. Claude Code has a built-in safety check that steps in and reviews actions when the provider doesn't.

Announcements use shorter names for these two reviewers. "Client-side checks" refers to the safety check built into Claude Code, and "server-side checks" refers to the review that the provider performs.

The arrangement with two reviewers has an end date. Claude Code's built-in safety check stops on February 16, 2027, at 10 AM Pacific Time (18:00 UTC), and the date applies to all organizations. What happens afterward depends on whether the provider supplies a review:

- A session that gets the provider's review works in Auto mode as it did before.
- An action that needs a review and doesn't receive one either waits for a user's approval or doesn't run.

For an IT administrator, the practical question before the cutoff is whether the provider actually reviews actions for each model that users can select, since Claude Code will no longer cover a missing review.